**From images to applied manifests in four steps**

Getting the pod-per-session agent onto a real cluster begins with three container images and ends with applied manifests. The images, named `agent`, `gateway` and `egress-proxy`, are built and pushed to a registry whose path is stored in `$REG`. TLS certificates for the egress proxy come next, from `./generate-certs.sh`. After that, the `claude-agent` namespace is created along with secrets and config. Finally, each file `$f` in `manifests/*.yaml` is passed through `sed "s|REGISTRY_URL|$REG|g" "$f" | kubectl apply -f -`. This sequence is the own-cluster procedure of the Claude Agent SDK Kubernetes hosting cookbook.